Newly moved to a derivatives desk, Sofia is told that she will deal with options, swaps and volatility on both currencies and stocks. She wants to know which tools a market data connector for Claude would offer her for that work.

In the Claude marketplace, the listing for the LSEG Connector (LSEG is London Stock Exchange Group) names four that fit. Two are `option_value` and `ir_swap`, whose names point to options and swaps. The other two are volatility surface tools: `fx_vol_surface` for foreign exchange and `equity_vol_surface` for equities.

These belong to a set of 20 listed tools. The listing says that the connector brings "valuation tools directly into conversational AI workflows", so that users can perform complex calculations and analyze financial instruments through natural language. Sofia would add it from the "LSEG" listing with "Add to Claude".